Months ago, a craft-marketplace engineer got Anthropic's bucket setup through by briefly lifting a Google Cloud rule and then restoring it. Now another apply will replace a permission grant, and she wonders whether the earlier workaround still covers her.

It doesn't. For customer-owned storage in Enterprise Frontier Safeguards (EFS, beta), which stores Sealed Safety Data in your own bucket, taking `constraints/iam.allowedPolicyMemberDomains` off the project, applying, and putting it back is a valid option called forcing account access. It must be repeated at every later apply that adds or replaces a grant.

The other option suits a constraint that can list only whole organizations. On the project, enforce `constraints/iam.managed.allowedPolicyMembers` with your own organization and the required accounts (Anthropic's seven and the project's Cloud Storage service agent), then override `constraints/iam.allowedPolicyMemberDomains`. Policy changes need up to 15 minutes.